`ANTHROPIC_API_KEY` holds a Claude Console API key, a value of the form `sk-ant-api03-...`, and the Claude Platform `ant` CLI picks it up from the environment. Keys are obtained at https://platform.claude.com/keys/api-keys. One class of key needs more: a personal key or service account key scoped to the organization must be paired with the workspace in which the command should run. That workspace is specified as an ID of the form `wrkspc_...`, through `ANTHROPIC_WORKSPACE_ID` or the `--workspace-id` flag.